**Reusing my break-on-idle loop after turning on dynamic workflows**

*It has worked fine for plain Claude Managed Agents (beta) sessions. Anything to change?*

Yes: add a check for open workflow runs. A run can be paused, for example by an interrupt from your client. A paused run is still open and its work isn't done, but unlike a running run it doesn't keep the session in `running`. The session can go idle with that run outstanding, and a loop that breaks on idle alone exits too early.

Record each `workflow_run_id` at `workflow_run.created`, remove it at `workflow_run.status_ended`, and let an idle end the loop only when that set is empty and `stop_reason` is `end_turn`.